An SDK client for Claude Platform on AWS (beta) errors out if no workspace ID can be found, and also if a region is needed but missing. Either value can come from the environment, through `ANTHROPIC_AWS_WORKSPACE_ID` and `AWS_REGION`. Values given at client creation take priority: `WorkspaceID` and `AWSRegion` in Go, `workspaceId` and `awsRegion` in TypeScript and PHP, and `workspace_id` and `aws_region` on Python's `AnthropicAWS`.

```python
from anthropic import AnthropicAWS

client = AnthropicAWS(
    workspace_id="YOUR_WORKSPACE_ID",
    aws_region="us-west-2",
)
```